Malik has just taken over developer tooling at an architecture software company on a Claude Team plan. His predecessor left a spreadsheet of GitHub organizations supposedly connected to Claude, and nobody knows whether it is current.

The live list is in **Organization settings > Git providers**, at claude.ai/admin-settings/source-control. Available on Team and Enterprise plans, the page shows which GitHub organizations are linked through the Claude GitHub App. These links are shared: Claude Code, Claude Tag, and Claude Security all use the same ones, so Malik doesn't need a separate inventory for each product.

If the page won't open for him, the reason is access. Viewing it takes either an Owner role or the Claude Ship Admin permission in the Claude organization, so he has to hold one of the two before he can retire the spreadsheet.